**Q: I like seeing how demos were actually made, not just the finished thing. What do authors in Anthropic's claude-code-playground have to record about their process?**

The entry README template in the claude-code-playground repository has a section called "How it was built" that asks for four items:

- **Model:** the publicly available model or models used, by public name.
- **Prompt(s):** the exact prompts, written inline or stored in a `prompts/` folder.
- **Transcript:** a link to the session transcript when it can be shared. When it can't, the author explains why not.
- **Iterations:** what the author tried, what failed and what they changed.

So a shared transcript is conditional, while the exact prompt wording is expected in either location.